**Four misconceptions about measuring a cheaper Claude configuration**

Teams that use an eval to reduce the cost of a Claude-powered app tend to hold these beliefs, and each one distorts the result.

**"A case that never passes needs a better prompt."** Persistent failure across every round points first at the grader, the component that scores the answers. Audit it before adding prompt text aimed at that case. Grading errors can also inflate wins: in one measured instance, a claimed gain of +9 points became +3 after re-grading.

**"The hardest cases are the best test of a router."** A difficulty router predicts how demanding a request is and chooses between models on that basis. Given only hard requests, it routes all of them to the big model, and the routing overhead buys nothing. A router can be priced only on the complete traffic mix. Even there, the saving is theoretical until the difficulty predictor itself has been tested.

**"The index got better, so the edit worked."** When the thing being tuned is generated stochastically, such as a built index or a wiki, build variance is part of the measurement. A control rebuild with nothing changed measures it, and that measurement precedes any verdict on an edit.

**"Our test split is a holdout."** It stops being one when its score selects each round's winner. From then on it is a selection set. The number to publish comes from confirm runs that were pre-registered, and some drop between train and holdout scores should be expected.